Summary quality often lacks clear-cut, objective metrics, which makes it hard to say whether one Claude summary beats another. Subjectivity does not rule out measurement, however: automated metrics, regular expressions and task-specific criteria can be combined into an evaluation good enough to give confidence in the output. Both halves of that position, that summarization is highly subjective and that workable evaluation is still possible, come from the Claude Cookbook guide "Summarization with Claude", published in August 2024.